**Q: My understanding is that the `binder-gauntlet` skill's profiling script covers the sequence descriptors of the reference panel, but not the structure ones by itself. True?**

A: True. The script `scripts/sequence_profile.py` in the `binder-gauntlet` skill reproduces every sequence column of the developability reference panel in the Binder Gauntlet back-tests. Those are descriptors calculated from the amino-acid sequence alone, such as isoelectric point or GRAVY, the mean Kyte–Doolittle hydropathy. The structure columns need two more things: a solvent-accessibility library and a model of the complex. For the published reference values, accessibility was computed with Biopython using the Shrake–Rupley method, a 1.4 Å probe and protein heavy atoms only.